Moving from one engagement to another in the claude-for-legal regulatory-legal plugin comes down to rewriting one line of the practice-level CLAUDE.md:

```
Active matter: <slug>
```

Before making that edit, Claude is instructed to check for the file `matters/<slug>/matter.md`; when no such file is found, it offers to create the matter with `/regulatory-legal:matter-workspace new <slug>`. After the edit, it displays a summary of the matter's matter.md, which lets the user verify that the intended matter is now the active one. The matter-workspace subcommand that does this is `switch`:

```
/regulatory-legal:matter-workspace switch <slug>
```